`Effort` is an enum in the C# SDK for the Claude API, and its value belongs inside the request's `OutputConfig` object. `MessageCreateParams` has no top-level effort property. The nested property accepts an enum member as written, because `ApiEnum<string, Effort>` defines an implicit conversion from `Effort`.

```csharp
var parameters = new MessageCreateParams {
    Model = "claude-opus-5-6",
    MaxTokens = 4096,
    OutputConfig = new OutputConfig { Effort = Effort.High },
    Messages = [new UserMessageParam { Content = "Review this design." }],
};
```